Which browsers and scripts talk to Claude from a coworking operator's offices? Its developer wants a table of client software and network address, with a name beside each row.

Four actor types in the Compliance API Activity Feed list `ip_address` and `user_agent` among their key fields. Each identifies the caller differently:

| `actor.type` | Identifier |
| --- | --- |
| `user_actor` | `user_id`, `email_address` |
| `api_actor` | `api_key_id` |
| `admin_api_key_actor` | `admin_api_key_id` |
| `unauthenticated_user_actor` | `unauthenticated_email_address` |

The table's name column should therefore be filled according to `actor.type`.

One address needs special handling. On the memory activities `platform_memory_store_created`, `platform_memory_created`, `platform_memory_updated` and `platform_memory_deleted`, the value `0.0.0.0` means that no client address was recorded. Display it as "not recorded", and draw no conclusion about who acted, since it does not show whether the user or Anthropic did.